**`docx` npm library: is `format: "bullet"` fine for a bullet list level?**

It is not, according to the docx skill tutorial (docx-js.md) in the resume-generator demo of the anthropics/claude-agent-sdk-demos repository. The tutorial marks this as critical: "Use LevelFormat.BULLET constant, NOT the string "bullet"". `LevelFormat` is one of the names imported with `require('docx')`, and its `BULLET` constant goes in the `format` field of a level inside the Document's `numbering` config:

```javascript
{ reference: "bullet-list",
  levels: [{ level: 0, format: LevelFormat.BULLET, text: "•", alignment: AlignmentType.LEFT,
    style: { paragraph: { indent: { left: 720, hanging: 360 } } } }] }
```

If your config has the plain string in that position, replace it with the constant.